**Adding content to a Word template without shifting its layout**

Consider the request "Populate the summary table with revenue, gross margin, and net retention for the last three years." The entries go into the existing table, column widths hold, and the layout does not reflow. Freshly drafted headings and bullets likewise follow the heading and paragraph styles already in the file. This behavior is the template-filling feature of Claude for Word, Anthropic's add-in for Microsoft Word on Pro, Max, Team, and Enterprise plans.